**What does Claude actually send when it saves a memory note?**

**Answer:** With the memory tool in your Claude API tools list, Claude's response ends with a `tool_use` block when it wants to save a note. Suppose an agent moving a codebase to a new library version was told to leave the payments folder alone. The block looks like this:

```json
{
  "type": "tool_use",
  "id": "toolu_01C4D5E6F7G8H9I0J1K2L3M4",
  "name": "memory",
  "input": {
    "command": "create",
    "path": "/memories/rules.md",
    "file_text": "Leave the payments folder alone. Another team owns it.\n"
  }
}
```

The `name` is `memory`, and `input` holds the command (`create`), the note's path, and the text to save in `file_text`. The block is only a request. Your code checks the path, writes the file, and replies with a `tool_result` block.